Can the role that uploads retained data to a customer-held Enterprise Frontier Safeguards (EFS) bucket on Amazon S3 download it again? It cannot. In the Terraform setup, uploading under `slab/`, `media/` and their `safeguards-data/` versions, along with aborting multipart uploads and listing their parts, belongs to the `ingest` role, which is granted no S3 get or delete action and nothing on `slab-manifest/`. A role limited to getting objects, getting versions and prefix-limited listing exists separately. It covers the same folders plus `slab-manifest/` and `safeguards-data/slab-manifest/`, writes nothing, and is named `read`.